**Adding a note to results returned by a search tool**

Suppose a custom tool in a Claude API application finds several documents and also needs to pass along an explanatory remark. Placing the remark next to the results as its own block in the `tool_result` triggers a validation error, since all blocks there must share the search result type. The working approach is to nest the remark one level deeper: write it as a `{"type": "text", "text": "..."}` entry in the `content` array of one of the `search_result` blocks. A side effect is that Claude can then cite the remark as well.